Why would a command skip the proxy when the proxy's address is set in the shell? The developer of a theater's seat-booking assistant set `ANTHROPIC_BASE_URL`, yet `ant` CLI commands that select a named profile never show up in the proxy's logs.

The `--profile` flag, which picks the named profile for a command, is the cause. Requests made with it ignore `ANTHROPIC_BASE_URL`. They also ignore any `Authorization` or `X-Api-Key` line in `ANTHROPIC_CUSTOM_HEADERS`, the variable for extra HTTP headers. The exception is a command to which you pipe a key or token.

To send a profile's Claude API requests through a proxy or gateway, name it in one of two places: the profile's `base_url` setting, or the `--base-url` flag, which overrides the API base URL.

```bash
ant --profile boxoffice --base-url https://proxy.example.com models list
```